New background information sometimes arrives after an agent has already begun a task in the Claude Managed Agents beta. Rewriting the session's configured `system` field is not an option, because that field is locked for as long as the session lasts, together with the model configuration and its `inference_geo` pin. Appending is allowed, though. Between turns, a developer can add system-level context by sending an event of type `system.message`.